Workflows built on `code_execution_20250522`, the legacy Python-only type of Claude's code execution tool, carry over to the current versions (`code_execution_20250825` or later) with no changes required. Existing Python code execution continues to work exactly as before. One area still calls for a check: application code that parses response blocks programmatically, since the API replaces `code_execution_result` with new response types for Bash and file operations.